**New sessions, messages, and approvals all return `400` for one agent. What links them?** *Self-hosted Claude Managed Agents, C# SDK. Other agents are fine.*

Check whether that agent is paused. A self-hosted server lets an agent be paused, and during the pause those three operations fail with a `400` error: creating sessions, sending messages, and sending tool confirmations.

The agent's open sessions give you a second clue. Their `Status` field (`Status` in C# and Go, `status` elsewhere) is an object for as long as the pause lasts, where it is normally a string. Client code that always reads the field as a string has to be changed to handle both forms.